**Q: I'm still learning how self-hosted environments fit together in the Claude API. When a work item is really a session that has to be run, how does it say which session it means?**

It says so through its work data. In the Claude API's beta Environments Work endpoints, `BetaSessionWorkData` is the resource type used when a work item represents a session that needs to be executed in a self-hosted environment. The object has two fields. `type` gives the type of work data and has the value `"session"`. `id` is a string holding the session identifier, of the form `session_...`.

```json
{"type": "session", "id": "session_..."}
```

Reading `id` tells you which session the work item refers to.